Getting RS256 signatures on ID tokens from the Sign in with Claude beta is a job for someone holding the Admin role in the Claude Console organization. That person finds the app at https://platform.claude.com/customers/oauth-apps, opens its **Settings** tab, picks **RS256**, and confirms with **Save changes**. Returning to the default later means picking **ES256**. The field holding these values is **ID token signing algorithm**.